**One type for several kinds of beta error object**

The Claude API's Beta reference has separate object types for different kinds of error. Among them are `BetaInvalidRequestErrorObject`, `BetaAuthenticationErrorObject` and `BetaBillingErrorObject`, and 6 more stand alongside these. A single union type, meaning a type whose value can be any one of its listed alternatives, gathers them all under one name. That union is `BetaErrorObject`.